An in-house employment lawyer has just been handed a complaint about a regional manager. She wants one consistent way to carry the matter from the first conversation to the final write-up without inventing her own tracking system.

Anthropic's claude-for-legal GitHub repository addresses this in its employment-legal plugin, also titled the Employment Counsel plugin. The plugin's internal-investigation skill is a shared reference framework for managing internal investigations from intake through final memo. It covers six pieces of work: a privileged investigation log, document processing with needle-finding (surfacing the documents that matter within a large set), source coverage tracking, Q&A against the log, memo drafting, and audience summaries.

She starts with `/employment-legal:investigation-open`, which loads the framework. As with everything in the plugin, the outputs are drafts for attorney review, so she still reviews, verifies and decides.